**Configuration table for a generic Compliance API iterator**

One iterator can walk every list in Anthropic's Compliance API if each endpoint family supplies three settings: what to send, when to stop, and what order to expect.

| Family | Send | Stop when | Order |
| --- | --- | --- | --- |
| Activities | `last_id` as `after_id` | `has_more` is `false` | Newest first |
| Chats, chat messages | `last_id` as `after_id` | `has_more` is `false` | Oldest first |
| Organizations, projects, project attachments, users, roles, role permissions, groups, group members | `next_page` as `page` | `has_more` is `false` | Endpoint-specific |
| Local and remote sessions | `next_page` as `page` | `next_page` is `null` | Newest first |
| Session messages | `next_page` as `page` | `next_page` is `null` | Oldest first by default |

The first two rows use the cursor scheme, which also returns `first_id` for use as `before_id`. The other rows use page tokens. Files need no row, because they are retrieved individually by ID.

Session endpoints get their own stop rule because their responses contain no `has_more` field. The order column matters because a cursor only picks the page direction, while the sort order determines the direction in time.

For the Activity Feed, the iterator doubles as a production backfill that moves toward older entries. Seed it with the stored cursor, or omit `after_id` to start from the beginning. Keep requesting `after_id=<last_id>` until `has_more` is `false`, and write the final `last_id` to storage only after every page it covers has been saved.